**Judging which peer company looks strongest with Claude**

Once comparable metrics for a group of companies are in hand, the question becomes which one is most attractive. Claude can order the peers by revenue growth and by margin expansion, work out a PEG ratio (a valuation metric) for every company, and use relative growth rates to spot those gaining market share. It can also call out any company whose margins are falling. Together these requests form the Analyze phase of the competitive analysis workflow, which sits between data retrieval and building the presentation.